Support lead Priya uploads skill bundles for her agents at a Claude Enterprise telecom company. She has been recording what each upload contains in a shared spreadsheet that nobody remembers to open, and she would like the explanation to stay attached to the upload itself.

Create Plugin (`POST /v1/organizations/plugins`), part of the Claude Plugins API, has an optional form field for this: `release_notes`. The text is stored with the version being created and is shown in the version history in claude.ai. It can be up to 5,000 characters long, so a lengthy changelog needs trimming before it is sent. In cURL, Priya adds the field beside her `files[]` parts:

```bash
-F 'release_notes=First version: refund and escalation skills.'
```

The Plugins API is available to Claude Enterprise organizations only; Claude Platform (Claude Console) organizations and organizations with HIPAA readiness enabled do not have it.